**If our gateway tokens are valid for five minutes, how much of that time does a self-hosted Claude Managed Agents server really use them?**

Up to three and a half minutes with default settings. Under `inference.credentials.supplier: oauth_exchange`, `inference.credentials.renew_before` (default `90s`) is the margin before expiry at which the server quits using its cached token. The next model call then gets a new one. Five minutes minus 90 seconds leaves 210 seconds.

The value also acts as a minimum. A token that is valid for less time than `renew_before` is refused outright, so the setting must stay below your tokens' lifetime. If someone later cuts the lifetime to under 90 seconds, lower it to match:

```yaml
inference:
  credentials:
    renew_before: 20s
```